**The multi-workspace notice and unpaired workspaces**

Claude Tag's notice "This channel is open to more than one Slack workspace" isn't limited to channels whose workspaces all belong to your Claude organization. It also appears in a channel shared with an unpaired workspace, meaning a Slack workspace that isn't paired to any Claude organization. In that situation, people from the unpaired workspace may be able to use Claude under your organization.